**Deleting leftover memory documents from a store someone archived**

Documents can outlive a teardown when their memory store was archived outside Terraform. From that point the Anthropic Terraform provider no longer manages the store, and a `terraform destroy` that reports success leaves both the store and its remaining documents in place. Removing them means deleting the store through the API, which requires its ID. To find that ID, list the memory stores with `include_archived`.